Two chores keep interrupting Diego's work on an open-source charting library: looking over changes for mistakes before they are merged, and writing up how new functions are used. He does both inside his main Claude Code conversation, and both pull that conversation away from the feature he is building.

These two chores, code review and documentation generation, are example workflows for custom Claude Code subagents. A subagent is an isolated assistant that handles a delegated task in its own context window and sends back a focused summary. Diego can ask Claude to write one custom subagent for code review and another for documentation generation. When he delegates either chore, the work is done separately and just the information he needs returns, which keeps his main context window clean for the feature.